A developer with several clones and worktrees of one GitHub repository may wonder which one a `claude-cli://` deep link will choose. Claude Code notes the directory path under the `owner/name` slug each time `claude` runs in a Git repository, keeping clones and worktrees distinct, and the latest place `claude` was run is the one selected. The chosen path appears in the welcome header. This is how the link's `repo` parameter is resolved.